**Issue #22 result in riv2025-long-horizon-coding-agent-demo**

Issue #22 was the agent run that followed the backend test verification fix in Anthropic's archived riv2025-long-horizon-coding-agent-demo project. Its CLAUDE.md reports 54 of 54 tests passing, split into 3 shared, 7 infrastructure, 6 backend and 38 frontend tests. By verification method, 18 tests used backend-verify.cjs, a script that runs shell commands and produces result files, while 36 used Playwright variants. The build order was also correct: shared, then infra, then backend, then frontend.